**How Claude decides when to read a Skill's instructions**

Suppose a Messages API request to `claude-opus-5-6` lists the PowerPoint Agent Skill in `container.skills`, enables code execution, and says "Create a presentation about renewable energy with 5 slides". The prompt never names the Skill. Claude determines automatically that a presentation task fits the PowerPoint Skill, loads the complete instructions, and executes the Skill's code to build the result. Until that match, Claude knew the Skill only by its name and description. Loading full instructions after a Skill proves relevant is called the second level of progressive disclosure.